Losing track of the brief across turns, calling the wrong tool and stopping before the job was done were the three ways that earlier orchestration models failed on long, multi-step creative tasks at the AI creative platform Magnific. An orchestration model here is the model that directs the platform's generative tools. Those same models were fine for single-step prompt rewriting. This account of the period before Magnific moved its agent to Claude comes from Francisco Castro, the company's VP of Engineering.